**A bad block from an older turn can stop a browser request**

The newest message in your conversation looks correct, but a browser result several turns back is malformed. The request still fails, because for the browser use tool the Claude API inspects all member calls and results in the conversation along with the toolset declaration. Choosing a model that lacks support for `browser_toolset_20260801` ends the same way. Claude doesn't run in either case. This differs from a failed browser action, which your application reports to Claude with `is_error: true`; here the API itself responds with `invalid_request_error`.